**Q: I'm new to this. To take a person out of just one group in Claude Enterprise, do I call the delete-user endpoint?**

No. `DELETE /v1/organizations/users/{user_id}` removes the person from the organization itself. Group membership has its own Admin API endpoints, nested under the group:

```
GET    /v1/organizations/rbac_groups/{rbac_group_id}/members
POST   /v1/organizations/rbac_groups/{rbac_group_id}/members
DELETE /v1/organizations/rbac_groups/{rbac_group_id}/members/{user_id}
```

`GET` reads who is in the group, and `POST` to the same path adds a member. The `DELETE` call is the one you want: it names both the group and the user, and removes that user from that group.

These endpoints exist only for Claude Enterprise (claude.ai) organizations. On your Enterprise Admin API key, group reads need the `read:rbac_groups` scope, and group `POST` and `DELETE` requests need `write:rbac_groups`.